The `anthropic-ratelimit-requests-*` response headers (`-limit`, `-remaining` and `-reset`) do not always report the shared budget on the Compliance API's Security posture endpoint. Two limits apply there: the parent organization's shared limit and the endpoint's own lower limit. When one of them refuses a request, the headers describe that one. When neither refuses it, the headers describe the limit with fewer requests left.